**Q: EU-based team here. When the policy-starter skill from claude-for-legal drafts our AI usage policy, what is it supposed to build from?**

For the EU, the policy-starter skill in Anthropic's ai-governance-legal plugin lists four kinds of model AI policy sources. One is the EU AI Act compliance framework, where the skill points to Article 4 on AI literacy and Article 17 on quality management. Another is national DPA AI guidance, for which it names CNIL, DSB, Garante and AEPD. The remaining two are EDPB guidelines and the AI policies of EU institutions. The skill tells Claude to search the web for the most recent published versions before drafting, and the result is a draft for attorney review.